**Q: My memo from the invention-intake skill says PURSUE. My understanding is that this only means it's worth a search and a lawyer's review, not that it's patentable. Correct?**

Correct. In the invention-intake skill of the ip-legal plugin (Anthropic's claude-for-legal repository), PURSUE means that enough screens are clear, or clearly fixable, to warrant a prior-art search and attorney review. The skill defines it as "passes the initial screen, investigation warranted" and states that it is not "patentable." The middle verdict, INVESTIGATE, means that one or more screens flagged something needing more information, specialist review or a clarifying question to the inventor before a pursue or decline decision can be made. An INVESTIGATE verdict has to name the specific open item.